**Q: So Morgan Stanley's Claude agent finds mismatched records and resolves them without anyone looking? That's how a colleague described it to me.**

Your colleague left out the review step. As Anthropic described it on December 18, 2026, the agent, developed using Claude Sonnet 4.6 and then in production, builds on controllers' expertise to help them investigate breaks and suggests actions for their review. Breaks are differences between financial records, and controllers are the finance staff who trace their causes at the monthly close. The stated purpose is to let controllers spend more time on analysis, judgment, and strategic decisions. Morgan Stanley professionals remain accountable for oversight, controls, and outcomes.